**Q: Claude apps gateway won't boot after I added a Bedrock guardrail. I wrote `version: 1`. What's wrong?**

The missing quotes are the problem. In the `guardrail` block of a `provider: bedrock` upstream, a bare `1` fails at boot, so write the number as `"1"`:

```yaml
upstreams:
  - provider: bedrock
    region: us-east-1
    auth: {}
    guardrail:
      id: gr-abc123
      version: "1"
```

Two fields identify the Amazon Bedrock guardrail. `id` accepts either the guardrail ID or its full ARN, and `version` accepts a published version number or `DRAFT`. Check also that the gateway server runs Claude Code v2.1.281 or later, which the `guardrail` block requires. The gateway reads `gateway.yaml` once, at startup, so start it again after the fix.